**Checking whether deferred tool loading really reduced input**

To verify the savings from tool search on the Claude API, a developer needs the input size of a request that contains it. The obvious instrument fails here, since server tools are rejected by the token-counting endpoint. What works instead is sending the request to the model with output capped at one token and looking at the input that gets billed. The cap is the parameter setting `max_tokens: 1`. Unlike a mere count, this runs the model, so it carries a very small cost.